Ramp developers run multiple sessions of Claude Code, Anthropic's AI coding assistant, at the same time on the same codebase. Each session handles a different task. Anthropic's customer story on Ramp, a financial operations platform, lists this practice under parallel development workflows and says that the parallel processing eliminates wait time and significantly increases throughput.